A quarterly report on how staff use Claude on their laptops keeps coming up short: the first two months of each quarter are empty. The developer's script reads transcripts through the Compliance API once every three months, expecting years of history. The organization has HIPAA readiness, one of Anthropic's data handling arrangements, enabled.

That arrangement explains the gap. Local session transcripts, from sessions on users' own machines, are normally stored for 6 years by default. For organizations with HIPAA readiness enabled, the Compliance API captures Cowork and Claude Code local sessions only, and it stores their transcripts for 30 days.

The fix is scheduling. The script has to run more often than every 30 days to see each transcript before it expires. The report should also say that its local-session figures cover Cowork and Claude Code only.